A consultant has to explain to a furniture maker's board how several AI agents can follow a planned process and still make their own decisions. The directors know factories well and software hardly at all, so he needs a comparison from their world.

Anthropic supplies one in its March 5, 2026 article "Common workflow patterns for AI agents—and when to use them", which compares an agent workflow to a manufacturing assembly line. Each station has a skilled worker making decisions about their specific tasks, but the overall flow is designed ahead of time. That stays true even when individual steps involve dynamic decisions like routing or retries.

Agent workflows operate the same way, Anthropic says. The agents correspond to the skilled workers, and the workflow is the line's design, giving agent intelligence within each step and a predictable process across the whole task.